Changing one string broke a shift-scheduling tool for restaurants. Its developer swapped the model ID to `claude-haiku-5-5`, and every Messages API request came back with a 400 error. The request still reserved a set number of tokens for reasoning, as it had on Claude Haiku 4.5:

```json
"thinking": { "type": "enabled", "budget_tokens": 8000 }
```

Claude Haiku 5.5 returns a 400 error for `{"type": "enabled", "budget_tokens": N}`. It uses adaptive thinking instead, where no token budget is given and `output_config.effort` sets how much the model thinks. The repaired request looks like this, with `medium` as an example effort level:

```json
{
  "model": "claude-haiku-5-5",
  "max_tokens": 16000,
  "thinking": { "type": "adaptive" },
  "output_config": { "effort": "medium" },
  "messages": [{ "role": "user", "content": "..." }]
}
```

Only the model ID, the `thinking` value and the added `output_config` differ from the original.